Mid-conversation system messages give Claude Fable 5.2 applications a way to require a specific tool call on the current turn, on platforms that offer them. The message has `role: "system"` and is appended after the latest `user` turn. It should do three things: name the tool, state that the call is required for this turn, and tell Claude to open its response with that call. Because nothing earlier in the conversation is edited, prior turns keep their prompt cache hits and their thinking blocks remain valid.